**Q: What does "Connection failed" mean on the encryption key screen?**

In the Claude Console, **Connection failed** means that the check on your key failed. This applies to customer-managed encryption keys (CMEK), where you supply the key from your own key management service.

Three actions run that same check: **Verify** in the Claude Console, **Add** on claude.ai, and the Admin API's validate call. The causes depend on your provider. On AWS KMS, one cause is a wrong organization ID in the `org_uuid` condition. On Google Cloud KMS, one is a disabled or destroyed key version. On Azure Key Vault, one is a role assignment that isn't yet in effect. Work through the causes for the provider that holds your key.